**Q: We list two auth servers in our remote MCP server's OAuth metadata. Claude tries them in turn, right?**

A: It doesn't. Claude's OAuth client reads the `authorization_servers` list in your metadata and uses the first entry only. Any entries after the first go unused, so a second server in that list won't act as a backup for Claude. Put the authorization server that you want Claude to sign users in with at the top of the list. The behavior is the same in claude.ai, Claude Desktop, Claude mobile, Claude Code, and Cowork, because they share one authentication infrastructure for connectors.